Contract status in a post-closing status report reflects the attorney's updates to the tracker file. No contract is reread while the report is being generated, so a development that has not been entered in the tracker will not show up. This limit is stated by the integration-management skill of Anthropic's corporate-legal plugin (claude-for-legal repository): "The skill reads the tracker, not the contracts, at report time."